Logs from a shipyard's cleanup job show the same failure twice, although one call was assigning a place for Claude's sessions to run and the other was removing one. Both came back as `400` with `runner_pool_restricted`.

In the Claude Tag API, a beta for Claude Enterprise organizations (header `experimental-claude-tag-2026-10-21`), that code covers two cases involving a restricted pool, a self-hosted runner pool that only some members may use:

- The request puts a channel or workspace on a restricted pool.
- The request changes or clears `environment_id` on a channel or workspace that is already on one.

The job should also watch for a second code. When the refused request also set the channel up, `error_code` is `slack_channel_set_up_settings_refused` instead. In both cases the fix lies outside the API: an organization owner moves the level onto or off the pool in claude.ai.